A passing run on Claude Opus 5.5 leaves two areas unexamined for code headed to Claude Opus 5.6: MCP tool lists, and progress updates, meaning `thinking` blocks that carry text between tool calls. Starting on the older model is allowed, but the hunt for overlooked edits to earlier turns has to happen on Claude Opus 5.6 itself, where conversations need to be append-only. The procedure for finding those missed edits is the prefix check test.